**Revisions that name an old Secret (Claude Enterprise MCP tunnels)**

A revision that names an old Secret is an earlier version of an MCP tunnel install whose `tunnel.connectTokenSecret` Helm value points at the Secret holding the previous connect token. In Claude Enterprise, such a revision must not be a rollback target once the Owner has revoked that token. Before revocation the situation differs: if new pods don't become Ready during the switch, you keep the old token, set the old Secret name again and apply that change.